`display_name` is the only body parameter of Update External Storage, the Claude API's beta endpoint for renaming a storage bucket in the organization's own cloud account. It holds a human-friendly display name and accepts one of two things: a string with a minimum length of 1 and a maximum length of 255, or null, which clears the name.

```json
{
  "display_name": "x"
}
```